**Annotated configuration: one lookup table for Claude Opus 5.6 IDs**

An application that ships to several platforms can keep its Claude Opus 5.6 identifiers in one place. The keys in this Python dictionary are the application's own labels, and the values are the platform IDs.

```python
OPUS_5_6_IDS = {
    "claude_api": "claude-opus-5-6",
    "claude_platform_on_aws": "claude-opus-5-6",
    "google_cloud_anthropic_managed": "claude-opus-5-6",
    "google_cloud_google_managed": "claude-opus-5-6",
    "bedrock_runtime": "global.anthropic.claude-opus-5-6",
}
```

*The first four rows.* The Claude API, Claude Platform on AWS and both versions of Claude Models on Google Cloud share one string. `claude-opus-5-6` is fixed, so the table needs neither a dated variant nor an alias column.

*The Bedrock row.* The key names `bedrock-runtime` on purpose, because this ID belongs to that endpoint, which serves the `InvokeModel` and `Converse` APIs. Its `global` prefix lets AWS route requests worldwide. Code that calls `bedrock-mantle` should consult that endpoint's supported models and fall back to `bedrock-runtime` if Claude Opus 5.6 is absent. An endpoint change should wait until you know that the features you rely on, token counting for example, are supported.

*The missing row.* Microsoft Foundry is left out because its value is chosen at deployment time. You create a Claude Opus 5.6 deployment and pass that deployment's name as the model ID, so the application reads it from per-environment settings. On Foundry, Claude Opus 5.6 is hosted only on Anthropic. Replacing an Azure-hosted deployment of Claude Opus 5.5, 5 or 4.8, or of Claude Sonnet 5, 5.5 or 5.6, therefore moves where prompts are processed.